**Bundles have no per-channel listing**

Bundles in Claude Tag are named sets of access, such as connectors and repositories. The Claude Tag API (beta, Claude Enterprise organizations only) doesn't include them in a channel read, and it has no endpoint that lists the Bundles of one Slack channel or workspace. Attachments are visible from the Bundle's side: list each Bundle's targets. Targets show only channels and workspaces, so they don't cover all of Claude's access. Check claude.ai for Bundles attached elsewhere, such as your Slack defaults.